`CreateFile` and `GetFile` separate uploading from reading in the AWS IAM model of Claude Platform on AWS. `aws-external-anthropic:CreateFile` is required for `POST /v1/files`. `aws-external-anthropic:GetFile` authorizes `GET /v1/files/{id}`, which returns metadata, and also `GET /v1/files/{id}/content`, which downloads the file. Since one action spans both reads, a principal holding read-only access is able to download file bytes and is not limited to listing files.